Pricing for thinking on Claude Platform has no line of its own. Thinking is the reasoning Claude does before it answers, and the Claude API bills those tokens at the output token price of the model that handled the request. When thinking blocks from earlier turns stay in the context of a later request, they are billed at that model's input token price. On Claude Opus 5.5, this means $20 per million tokens for new thinking and $4 per million for thinking blocks that return as input, in USD.